A running club's developer is turning her Mac setup notes into a script that a Windows teammate can also follow. The goal is to let Claude call their private race-results server, and she has reached the step that produces the proxy's certificate.

In the quickstart for MCP tunnels on Claude Platform (research preview), this step creates a certificate signing request (CSR) and signs it with the developer's own certificate authority, `data/ca.crt` and `data/ca.key`. The file `data/tls.ext` holds the certificate's extensions. On macOS or Linux:

```bash
openssl req -newkey rsa:2048 -nodes \
  -keyout data/tls.key -out /tmp/server.csr \
  -subj "/CN=${TUNNEL_DOMAIN}"
openssl x509 -req -in /tmp/server.csr \
  -CA data/ca.crt -CAkey data/ca.key -CAcreateserial \
  -out data/tls.crt -days 90 -extfile data/tls.ext

chmod 644 data/tls.key
```

Her teammate's PowerShell version writes the CSR to `data/server.csr` instead of `/tmp/server.csr`, and it has no `chmod` step.